An ad export with spend and clicks but no conversion column shows what traffic cost and nothing about what it produced. In that situation Claude should tell the owner which column is missing and offer the export setting that adds it. Figures that are present need care as well, because currency symbols and thousands separators come through as text and have to be removed before any calculation. Both instructions belong to the ad-manager skill of Anthropic's Small Business plugin.